A marketing director at a consumer lender receives a note from legal saying only that disclosures must be "enhanced." She cannot brief her designers on that and asks for something her team can act on.

The policy-diff skill in Anthropic's claude-for-legal repository, part of the regulatory-legal plugin, aims for that level of detail. Step 1 of its workflow tells Claude to read the regulatory change and list each discrete new or changed requirement in a table:

```
| # | Requirement | Effective | Citation |
|---|---|---|---|
| 1 | [what it requires] | [date] | [section] |
```

Each row must be specific. The skill says that "Enhanced disclosure requirements" is not a requirement, while "Must disclose X in Y format at Z point in the flow" is. A row in that form gives her the content, format and placement, alongside an effective date and a citation.